Migration off a deprecated Claude model (still functional, no longer recommended) means moving all usage to Anthropic's recommended replacement or to another active model before the retirement date. After retirement, requests to the old model fail. Anthropic suggests testing applications thoroughly with the new model well before that date, and updating code to the replacement as soon as possible. It also advises checking the deprecation documentation regularly and contacting the support team with questions or for migration help.